**Troubleshooting a Claude API eval: one variant fails more often, and the batch sometimes stalls**

*Symptom.* Two prompt variants run through an eval runner (the code that calls the Claude API for each test case and records results). The variant run in the afternoon scores lower, and on some nights a few workers never finish.

*Look for unretried transient errors first.* A 429 or 529 that is not retried appears as a spurious failure, which can make one variant or one time of day look worse than it is. Retry these errors with jittered backoff and a cap on the number of attempts.

*Inspect the retry delay.* A loop that retries with zero delay is worse than no retry at all. It multiplies cost invisibly, and a single 429 can grow into a torn-down batch.

*Check whether retries are visible in the data.* Each result row should carry its attempt count. With that field you can exclude retries from latency and compare attempts run with attempts scored directly in the results. Without it, the gap shows up only on the bill.

*For stalled workers, examine the timeout.* An inactivity timer fires when a stream goes quiet, but a hung streaming connection can keep emitting keepalives indefinitely and never look quiet. Only a hard wall-clock ceiling on total case time, independent of whether the stream seems alive, reclaims the worker slot.

*Confirm where timed-out attempts go.* When the ceiling fires, write the attempt as a timeout to `errors.jsonl`, the sidecar file for attempts that produced no scorable output. Scoring it as a zero would charge a plumbing problem to the model.